The category taxonomy of the ticket-triage skill, part of Anthropic's customer-support plugin, is a table of nine ticket categories: Bug, How-to, Feature request, Billing, Account, Integration, Security, Data and Performance. Each row gives a short description of the category and a list of signal words, meaning words or phrases in a customer's message that point toward that category, such as "refund" for Billing or "timeout" for Performance.